**How tenant and organization Config settings relate**

*Q: There's a Config page at the tenant level and another in my organization in Claude for Government. Are they different things? How do I tell which one I'm changing?*

They are the same page at different levels. Config, under Settings in the web portal, sets product behavior for the people you manage. The tenant (your agency's deployment) and each organization inside it have the same Config page, and each level starts from the one above it, so an organization begins with the tenant's values.

To see where an edit will land, look at the scope bar at the top of the page, which shows the level you are editing. A value that a tenant administrator has locked can't be changed in an organization's Config.